Inspecting Admin API traffic from an Anthropic SDK or the `ant` CLI may show an API key traveling as a bearer credential. That is expected for releases that send API version `2026-10-21`, which place the key in the `authorization: Bearer` header. The Admin API accepts a key there, and it equally accepts one in `x-api-key`, so either header authenticates an API key.